A ticket-booking agent for a concert venue never adds or removes a function, but its prompts still stop being reused. Its tool schemas are regenerated on each call, and the JSON keys don't always come out in the same order.

Cache diagnostics on the Claude API identifies this. With `diagnostics.previous_message_id` pointing at the prior response, the result is `tools_changed`, meaning the `tools` array differs. That type covers tools added, removed or reordered between turns, and also `input_schema` JSON serialized non-deterministically. Prompt caching needs a byte-identical prefix, so key order matters.

Send the same tool list in a fixed order on every turn, and serialize schemas deterministically, for example by sorting keys. In Python, the schema can be normalized once at startup:

```python
import json

stable_schema = json.loads(json.dumps(raw_schema, sort_keys=True))
```

Use `stable_schema` as the tool's `input_schema` in every request.